Embedding AI capabilities in Claude artifacts is the feature that turns an artifact, a creation built through conversation with Claude, into an interactive, AI-powered app. When Anthropic announced the feature on June 25, 2025, it was available in beta. The announcement presented it alongside a new dedicated space for viewing artifacts in the Claude app.